# Worked example: tracing one system through the Claude Platform IP allowlist

A team in a Claude Platform organization has enabled IP allowlisting (beta), which denies covered requests from public IP addresses outside a list of ranges. The list has one entry, `203.0.113.0/24`. Five kinds of activity show where the check applies.

**1. A backend at `203.0.113.5` calls the Sessions endpoint of Claude Managed Agents.** The endpoint is covered, along with Agents, Environments, Vaults, and Memory stores, for both API keys and Workload Identity Federation tokens. The address is inside the range, so the allowlist doesn't deny the request.

**2. The agent makes network connections in the Managed Agents runtime.** The allowlist plays no part. Its scope is requests to the endpoints, and it excludes the agents themselves and all runtime networking.

**3. A script on an unlisted address calls the Messages API.** The request is rejected with a 403 `permission_error`:

```text
Your IP address isn't in this organization's allowed range.
```

**4. A separate service uses Claude in Amazon Bedrock.** The list doesn't apply there. It also doesn't apply to Claude Platform on AWS, Claude Models on Google Cloud, or Claude in Microsoft Foundry.

**5. An old API key is used from inside `203.0.113.0/24`.** The allowlist compares addresses and doesn't limit how long a key works, so the key's age gives it no reason to deny the call. To bound the time as well, the team sets a short key expiration or adopts Workload Identity Federation, which uses short-lived tokens instead of keys. That approach is safer than depending on the allowlist alone.